Enabling the agent toolset is a step to take when you create an agent in Claude Managed Agents that will use a memory store (a beta collection of text documents kept across sessions). An attached store is mounted as a directory in the session's sandbox, and the agent reads and writes it with the file tools it uses for the rest of the filesystem. Those interactions require the toolset. Amazon Bedrock is the exception to the mounted-directory model: there the agent reaches a store through memory tools that the service runs.